# Three ways a Claude Sonnet 5.6 turn gets cut short, and how to recover

## The response stops before the tool call

Forced tool use, such as `tool_choice={"type": "tool", "name": "get_weather"}`, is unavailable on Claude Sonnet 5.6. Its replacement combines `auto`, strict tools, and a prompt that names the tool. Thinking counts toward `max_tokens`, so a request without an effort level and room for thinking can end before the call. This Python SDK version sets both:

```python
client.messages.create(
    model="claude-sonnet-5-6",
    max_tokens=16000,
    output_config={"effort": "medium"},
    tools=[{**tool, "strict": True} for tool in tools],
    tool_choice={"type": "auto"},
    messages=[
        {
            "role": "user",
            "content": "What's the weather in Paris? Use the get_weather tool.",
        }
    ],
)
```

For strict tools and structured outputs, estimate the output with thinking included and allow roughly double. Claude Sonnet 5.6 can spend more output tokens than it returns. The field is `maxTokens` in Java and PHP, and `MaxTokens` in C# and Go.

## A stream ends in the middle of a tool call

When streaming strict tool use or structured outputs, a tool call that never received its `content_block_stop` event is unfinished. Discard it without running it or returning it to the API. Such a stream can finish with an `error` event. Check your own idle timeout as well: events can be up to 30 seconds apart, so a short limit can abandon a healthy stream.

## A text answer was interrupted

Code from Claude Sonnet 4.5, Sonnet 4, or Haiku 4.5 may resume by prefilling the last assistant turn, which Claude Sonnet 5.6 rejects. Ask in a user message instead: "Your previous response was interrupted and ended with `[previous_response]`. Continue from where you left off." Context reminders travel in the user turn too, and clear instructions there usually settle unwanted refusals.